A freelance translator on Claude's Free plan heard from a colleague that a model called Fable was worth trying, but she could find no such name in her app. The cause is her plan. Claude Fable 5.2, Claude Fable 5.1, and Claude Fable 5 aren't offered on the Free plan. They are available on every paid plan: Pro, Max, Ultra, Team, and Enterprise.

She doesn't have to match a subscription to a particular version, because all three models follow the same rules on a given plan. The plan does decide how she pays. Max and Ultra include Fable models for up to 50% of the weekly usage limits, while Pro runs them on pay-as-you-go usage credits, which cover usage beyond what the plan includes.